**A 400 error from a misplaced operator instruction**

When an application has a new instruction ready but Claude spoke last, it can't add the instruction as a system message yet. The next user message goes in first, whether it holds typed text or tool results, and the instruction follows it. The Claude API answers with a 400 error when a request violates these positioning requirements. They are the placement rules for `role: "system"` messages, the appended operator messages available on Claude models that accept system messages.